Priya runs assays at a small biotech lab, and her results live in Benchling. Most afternoons she also has Claude open while she drafts summaries and thinks through next experiments. She wonders whether the AI that comes with her research platform can be reached from that same Claude conversation.

It can, through the Benchling connector. A connector is an add-on that links an outside service to Claude, and this one gives access to Benchling's scientific AI for research directly inside Claude. It is listed in the Claude marketplace at claude.com/marketplace/plugins/benchling, where the page offers an "Add to Claude" button. Before it will work, AI Chat must be enabled in Priya's Benchling account.